Besides editing code, `/claude-api migrate` looks at prompts. The `claude-api` Agent Skill calls this prompt-behavior tuning: during a move to a newer Claude model, it flags prompts that might behave differently on the target. Four kinds are flagged, namely length-control prompts, tool-triggering prompts, subagent prompts and instruction-following prompts.